**Is `auto` basically `always_ask` with fewer interruptions? I'd like to switch `bash` over but still sign off on anything irreversible.**

No. In Claude Managed Agents, `auto` is a permission policy under which the server evaluates each tool call, and it is not a human checkpoint. When the server determines that a call is safe, the call runs before any person has seen it, and its effects may not be reversible. You can't count on getting a sign-off step.

If a person must review a tool's calls before they run, give that tool `always_ask`. The rest of the toolset can stay on `auto`:

```json
{
  "type": "agent_toolset_20260401",
  "default_config": { "permission_policy": { "type": "auto" } },
  "configs": [
    { "name": "bash", "permission_policy": { "type": "always_ask" } },
    { "name": "web_fetch", "enabled": false },
    { "name": "web_search", "enabled": false }
  ]
}
```